To print a person's name beside each request for a new tool in Claude Enterprise, a theme park's developer wrote a lookup step that fetches the whole user list and joins on ID.

The join is unnecessary. In the Admin API's Connectors API, any entry that names a member carries that member's user ID, name and email address. This call, which returns one entry for each time a current member asked for a connector, is an example:

```http
GET /v1/organizations/connector_requests/{directory_connector_id}/requesters
anthropic-beta: ce-connectors-2026-09-16
```

It also means that the responses contain personal data about members, so a stored copy of a raw response contains it too.

`{directory_connector_id}` is the request's `directory_connector.id`. A Compliance Access Key needs `read:compliance_org_data` and the Compliance API on. The API is a Claude Enterprise beta, unavailable with HIPAA readiness enabled, and the header is required on every request.